After a university hackathon ends, the volunteer organizer, Lina, tries to tear down everything she set up for it. Terraform will not remove the Anthropic Workspace she created, and she wants to know why.

The cause is `deletion_protection`, a Boolean argument of the `anthropic_workspace` resource in the Anthropic Terraform provider. It defaults to `true`, and while it is `true` Terraform refuses to destroy or replace the workspace. Destroying or replacing a workspace archives it.

Removal takes two steps, in order. Lina first sets the argument to `false` and applies that change:

```terraform
resource "anthropic_workspace" "example_workspace" {
  name                = "Workspace Name"
  deletion_protection = false
}
```

Once that apply has gone through, she can destroy the workspace. The same sequence holds when the goal is to replace a workspace rather than destroy it.